**Q: Some of the date fields on my tunnel certificates come back null in Terraform. What do these dates mean, and what does a null tell me?**

The `anthropic_beta_tunnel_certificates` data source in the Anthropic Terraform provider returns three timestamps on each entry in `items`, all as RFC 3339 datetime strings.

- `created_at` is when the certificate was registered.
- `expires_at` is when the certificate expires. It is `null` if the certificate does not expire.
- `archived_at` is when the certificate was archived. It is null if the certificate is still in the trusted set.

A null therefore means something different in each field: no expiry in `expires_at`, and continued membership in the trusted set in `archived_at`. Archived certificates are returned only when the `include_archived` argument is true, since it defaults to false.